A structured audit checklist, severity classification and an output format are what the Pigment plugin in the Claude marketplace covers for the job of examining a Pigment application. Whether the job is called an audit, a review or a health check, the execution skill meant for it is `auditing-a-pigment-application`.